The sales team at a solar installer wants Claude to look up customer records from Slack. Raj, their operations analyst, offers his personal login to the records system, then wonders what happens when he changes jobs.

A Claude Tag connector is the better fit. A connector is a service Claude Tag reaches with a credential of its own. Each connector holds one or more credentials, such as an API key for the service, and these belong to the agent identity (the service accounts Claude acts with) rather than to any user.

Raj asks an Owner or a Claude Tag admin to open **Claude's access** at `claude.ai/admin-settings/claude-tag`, go to the **Claude's connectors** tab, add the records system with its API key, and choose where that credential applies. Nothing in the setup rests on Raj's account.